**Remote connector or desktop extension? I need Claude to work with stuff on my own laptop.**

Choose a desktop extension. Desktop extensions give Claude Desktop access to local resources that remote connectors cannot reach, so they are the right fit whenever Claude has to read or manipulate something on your machine.

The reason is where the server runs. A desktop extension is an installable package that runs its Model Context Protocol (MCP) server locally, on your laptop itself. From there it can work with your filesystem directly for code editing and Git operations, and with locally installed tools like Docker, IDEs and databases. Those local resources are out of a remote connector's reach.